A front-end developer at a property management firm has spent an afternoon hunting for a single JavaScript library dedicated to Zoom's email product, and she cannot find one to install. The Zoom Mail Integration reference (`zmail-sdk.md`) explains why. It belongs to the zoom-apps-sdk skill of the partner-built Zoom plugin for Claude, in Anthropic's knowledge-work-plugins GitHub repository, and it stresses that there is no standalone "ZMail JS SDK".

Zoom Mail integration uses two tools instead. The Zoom Mail REST API handles server-side email operations, such as sending messages and creating drafts. The Zoom Apps SDK builds mail plugins, which are apps that run inside the Zoom client. If she wants her backend to send tenant notices, she needs the REST API. If she wants a panel that staff use while writing mail in Zoom, she needs the Zoom Apps SDK.